**A workflow that completes a form and attaches a file**

Take a workflow in which Claude fills in a web form, moves between tabs, attaches a document, and reports a downloaded receipt. Screenshots and clicks were the base layer for such work, and on August 19, 2026 the Claude API launched a toolset that went further, with form input, tab management, element references, and download reporting. Attaching the document relied on file upload, which the developer had to opt into. The toolset, which drove a browser hosted by the developer's application, was the browser use tool, `browser_toolset_20260801`.